**Built-in browser from web and mobile**

The browser built into the Claude Desktop app is not limited to desktop sessions. Claude Cowork on web or mobile can use it too, on the condition that the desktop app is online. Cowork on web and Claude Mobile is offered on Pro, Max, Ultra, and Team plans (in beta on Team), and on Enterprise plans when an owner enables it.